**Q: A colleague told me that `usage_report` is the standard way to pull Claude Enterprise token usage, so I was going to build our new dashboard on it. Good plan?**

That advice is out of date. `GET /v1/organizations/analytics/usage_report` is one of the legacy Claude Enterprise usage and cost reports. A new integration such as your dashboard should use this endpoint in the Usage and Cost Analytics API instead:

```
GET /v1/organizations/analytics/usage
```

The two paths look alike, so check the ending: `usage_report` is the legacy endpoint, and `usage` is the one for new work. If your colleague's team already has code that calls `usage_report`, they can move it over by following Anthropic's guide "Migrate from the Claude Enterprise usage and cost reports".